**My reps lose their evenings to post-call admin. What can Claude do with a call transcript?**

Anthropic's Claude for sales page describes a command for this:

```
/sales:call-summary
```

It takes a Gong or Fireflies transcript and turns it into the follow-up email, the next steps and structured CRM fields. Those fields are use case, competition, decision process and risks. The reps then review and send what `/sales:call-summary` drafts. Anthropic says the CRM record stays current this way, without an evening of data entry.